**Q: Claude Code shows "spend limit reached", so I went looking for my monthly limit on claude.ai. We connect through a Claude apps gateway. Am I in the right place?**

No. Two similar messages refer to different caps. A lowercase `spend limit reached`, seen while connected through a Claude apps gateway, is a cap that your gateway operator set:

```text
spend limit reached · resets Nov 30, 4pm (America/Los_Angeles)
```

`You've hit your monthly spend limit` is the other one. It is a limit on usage credits on a plan with included usage, and that limit is raised on claude.ai.

For the gateway cap, wait until the reset time if one is shown. Ask your gateway operator to raise the cap if there is no reset time or date, or if you're still blocked after it passes.